Halfway through generating audio for a Portuguese lesson, the speech server behind a language-learning app crashes. Claude had been told minutes earlier that the job was in progress, and the developer now has to report that it ended badly.

With async tools on the Messages API, supported on Claude Opus 4.8 and newer models, the job's first `tool_result` block had `status: "running"`. To close the call with an error, send another `tool_result` block for it with `status: "failed"`. That value means the same as `is_error: true`.

Use one field or the other, since a block can't have both `status` and `is_error`, whatever their values. The `content` of a `failed` result must be text and can't be empty, so write something like "Job audio-318 stopped: the speech server crashed." Repeating the job ID can help Claude match the error to its call when several are running.